A data engineer starts a long-running repeated task in Claude Code and wonders where the session records that a loop is active, and what will finally make it stop.

He is using the Ralph Loop plugin from Anthropic's claude-plugins-official repository. According to the plugin's help command, running `/ralph-loop` creates a state file at `.claude/.ralph-loop.local.md`. Claude then works on the task, and each time it tries to exit, a stop hook intercepts the attempt and feeds back the same prompt. The loop continues until one of two things happens: the completion promise is detected, or the maximum number of iterations is reached. The completion promise is the phrase set with `--completion-promise <text>`, and the maximum is the number set with `--max-iterations <n>`.